A bank's cloud team is preparing storage for an internal policy-search assistant. Its AWS organization denies outside accounts by default, and exceptions take weeks to clear a change board. The developer wants to know where to put the storage and what to request ahead of time.

For Enterprise Frontier Safeguards (EFS, in beta) on Claude Platform on AWS, the storage is an Amazon S3 bucket located in one of the supported AWS regions. Anthropic recommends `us-east-1` for the bucket. The cloud account and region should be chosen before setup starts.

Anthropic reads from and writes to this bucket, so the block on outsiders matters. If the AWS organization uses resource control policies (RCPs) to shut out outside accounts, the team should ask early for an exception for Anthropic's AWS account. Given the slow change board, that request belongs at the start of the project.